Stating a setting explicitly even when it matches the default is the advice for one part of a `multiagent_20261001` agent's configuration in the Claude Managed Agents beta. A developer who wants the agent to be able to launch workflow runs would get that by omitting the field when creating the agent, since dynamic workflows come enabled on this type. The recommendation is to include the field in the config regardless, and the field in question is `workflows`.